After a merger, a bicycle-sharing operator has two styles of infrastructure: a Kubernetes cluster from one company and standalone Linux servers from the other. A developer must make a private dock-status server usable from claude.ai and is unsure which install method applies.

For a Claude Enterprise MCP tunnel, which adds a private Model Context Protocol (MCP) server as a custom connector, the method follows from where the tunnel stack runs. The stack is a few containers from Anthropic's published images.

- In the Kubernetes cluster, deploy it with Helm.
- On one of the Linux hosts, deploy it with Docker Compose.

Either path includes testing a tool call, which has to come from Claude because nothing else can send requests to the tunnel domain. Before deployment, the organization needs tunnel access from its Anthropic account team, and an Owner creates the tunnel and its tokens under **Organization settings > Tunnels**.